# Side by side: replacing tool runner compaction in TypeScript and Ruby

Two Claude SDKs lose the same feature in their releases for API version `2026-10-21`. The TypeScript and Ruby tool runners used to compact a conversation, meaning summarize it, by sending an extra request from the client. That client-side mechanism is removed. Server-side compaction, a beta feature, takes its place and produces the summary inside the API.

| | TypeScript | Ruby |
|---|---|---|
| Removed option | `compactionControl` | `compaction_control:` |
| Version where it stopped working | v0.129.0 | v1.74.0 |
| Error it produced then | `AnthropicError` | `ArgumentError` |

TypeScript also drops the module `@anthropic-ai/sdk/lib/tools/CompactionControl`. Because the option is absent from the tool runner's parameters type, the compiler reports it as an unknown property.

Both replacements enable the `compact-2026-01-12` beta and add a `compact_20260112` edit under `context_management`. In TypeScript, this stands in for `compactionControl: { enabled: true, contextTokenThreshold: 100_000 }`:

```typescript
const runner = client.beta.messages.toolRunner({
  // ...
  betas: ["compact-2026-01-12"],
  context_management: {
    edits: [{ type: "compact_20260112", trigger: { type: "input_tokens", value: 100_000 } }]
  }
});
```

In Ruby, this stands in for `compaction_control: {enabled: true, context_token_threshold: 100_000}`, with symbols for the two `type` values:

```ruby
runner = client.beta.messages.tool_runner(
  # ...
  betas: ["compact-2026-01-12"],
  context_management: {
    edits: [{type: :compact_20260112, trigger: {type: :input_tokens, value: 100_000}}]
  }
)
```

The old threshold number moves into the trigger's `value`, which has a floor of 50,000 tokens in either language. Server-side compaction also offers `pause_after_compaction` and custom `instructions`.